Getting set up, building, and keeping a record of what was learned each have a matching item in one Claude plugin for Automation Anywhere work. Setup comes as guided onboarding, building comes with a playbook, and lessons go into a learnings log described as "self-improving." All three are named as included in the marketplace listing for Automation Anywhere Code.